It's late on a Friday at a regional newspaper, and the developer who runs the newsroom's Claude Enterprise MCP tunnel on Docker Compose has a half-finished connect token switch. The second tunnel client failed and has been removed, and the fix depends on a colleague who is away.

When the cause can't be corrected immediately, the old connect token goes back into storage. The old client is still serving, but it reads `data/connect-token` if it restarts. She takes the old token from her secrets manager and, in the same shell and deployment directory, runs the command that stored the new one:

```bash
(
  sudo -v && printf 'Connect token: ' && read -rs TOKEN; echo
  [ -n "$TOKEN" ] && printf %s "$TOKEN" |
    sudo install -m 0400 -o 65532 -g 65532 /dev/stdin data/connect-token &&
    sudo ls -l data/connect-token
)
```

The listing should show the current time and a size above zero.